**Q: I'm new to the Anthropic Go SDK and want to manage my organization's API keys from code. Where do those calls live?**

They are in the beta part of the client. In the Anthropic Go SDK (anthropic-sdk-go), an organization's API keys are handled by the service `client.Beta.Organization.APIKeys`. It has three methods:

- `Get` fetches one key by its ID.
- `Update` changes one key, identified by its ID.
- `List` returns a page of the organization's keys.

Those three are the whole method list of this beta service, so `New` and `Delete` are not among them. All three take a `context.Context` first and call endpoints under /v1/organizations/api_keys. An individual key comes back as the type `anthropic.BetaAPIKey`.